`MeetingAICompanionQuerySettingOptions` describes who can ask AI Companion questions, and about which discussions, in the Zoom Meeting SDK for Windows. Changes arrive through `onQuerySettingChanged`. The Zoom plugin's example in anthropics/knowledge-work-plugins handles three of its values and leaves a placeholder comment for other settings:

```cpp
void onQuerySettingChanged(MeetingAICompanionQuerySettingOptions eSetting) override {
    switch (eSetting) {
        case MeetingAICompanionQuerySettingOptions_WhenQueryStarted:
            // All can ask about discussions since AI started
            break;
        case MeetingAICompanionQuerySettingOptions_WhenParticipantsJoin:
            // Can ask about discussions since they joined
            break;
        case MeetingAICompanionQuerySettingOptions_OnlyHost:
            // Only host can ask questions
            break;
        // ... handle other settings
    }
}
```